Yuki suspects one of her team's hooks is slowing Claude Code down, but her traces contain no hook spans at all, even after she added settings to the repository.

The `claude_code.hook` span appears only under detailed beta tracing, which needs both `ENABLE_BETA_TRACING_DETAILED=1` and `BETA_TRACING_ENDPOINT`. Both variables are ignored in project and local settings, so Yuki must set them in her shell, user settings or managed settings. The pair also changes where her logs and traces go.

In interactive CLI sessions, her organization must additionally be allowlisted for the feature. Agent SDK sessions and non-interactive `-p` sessions need no allowlisting, so she can reproduce the slowdown with `-p`. She should enable `ENABLE_BETA_TRACING_DETAILED` only for debugging and keep it out of production, since export volume is high and its content attributes aren't part of the stable span schema.